Memory in Claude Managed Agents was already being put to three kinds of use when Anthropic announced its public beta. Anthropic reported that teams had been using it to close feedback loops, to speed up verification, and to replace custom retrieval infrastructure. The teams it named were Netflix, Rakuten, Wisedocs, and Ando.